A sports-statistics app lets claude-sonnet-5 use server tools to build match breakdowns. After a refusal, the developer retries on another model with a clean slate and is surprised to see the tools run again.

That is expected with Resumable Messages, the Claude API beta enabled by `resumption-2026-10-08`. When a retry carries the refusal's token in `resumption.token` but `messages` has none of the turn's complete blocks, or no block completed, the other model starts the turn again. Server tools can then run a second time.

For this kind of restart, the app discards the turn's earlier blocks and removes the incomplete block from its display, because the other model never sees it. It sends `container` as the first request of the turn did. To have the other model take over instead, it would end `messages` in all the complete blocks.